**A history view limited to two kinds of event**

A dashboard panel should display tool activity from a Claude Managed Agents (beta) session, without the messages and status changes around it. Rather than retrieving the full history, name the event types you want in the request. Using Python:

```python
events = client.beta.sessions.events.list(
    session.id,
    types=["agent.tool_use", "agent.tool_result"],
)
```

The response holds `agent.tool_use` and `agent.tool_result` events and no other types. The argument responsible for the narrowing is `types`.